**`inferenceGatewayAutoModeServerChecks`**

Setting this configuration key to `false` turns off server-side Auto mode checks in Claude Desktop on third-party (3P). It is one way to stop Auto mode turns from failing when an LLM gateway, or the provider behind it, rejects requests for the provider's Auto mode review. An administrator can use it until the gateway meets the requirements for that review. The workaround has a time limit: it works only until the built-in safety check ends.